The editor of a small sailing club's quarterly magazine is browsing the Claude marketplace and comes across a listing with a name he doesn't recognize. He wonders whether it has anything to do with putting a magazine online.

It does. Flipsnack is a platform for creating, publishing and sharing digital flipbooks, and the examples given for it are catalogs, magazines, brochures and reports. A club magazine fits that list directly, and so would the club's annual report or a membership brochure.

The marketplace entry he found is the Flipsnack connector, which lets a person work from Claude with the flipbook collections in their own Flipsnack account. The platform is where the flipbooks are made, published and shared. To reach them from Claude, the editor would need admin access to a Flipsnack workspace on a paid plan.